**Q: My understanding is that a state law can sometimes trump the auto-renewal clause two companies signed. Does Anthropic's SaaS review skill recognize that?**

Yes, it does. The saas-msa-review skill in the commercial-legal plugin of anthropics/claude-for-legal notes that some states have auto-renewal statutes that override private contract terms. It makes the wider point that several SaaS terms are jurisdiction-sensitive, naming auto-renewal notice requirements, price-escalation caps, data-portability mandates and subprocessor rules. According to the skill, California, New York and EU rules diverge materially on these. For that reason it has Claude flag deals that span jurisdictions with statutory overrides, since the team's usual analysis may not transfer as written.